# Troubleshooting: "I can't get into Claude Science"

**Symptom.** You want to use Claude Science, the beta feature that gives Claude tools for scientific research, but you cannot reach it or cannot find your earlier work. The checks below go from the broadest cause to the narrowest.

**Check 1: Is your plan one of the five in the rollout?**
The rollout covers Pro, Max, Ultra, Team, and Enterprise. Confirm that your account is on one of these plans.

**Check 2: Are you on Team or Enterprise?**
On these two plans the feature has to be enabled by an Owner or Primary Owner before you can use it. Ask a person in one of those roles to visit Organization settings > Claude Science, found at claude.ai/admin-settings/claude-science, and turn it on. If you hold one of those roles yourself, you can make the change directly.

**Check 3: Are you looking in the right place?**
Anyone used to the standalone Claude Science desktop app should know that access is moving into Claude. Go to claude.ai/science to use it there.

**Check 4: Is the real problem that your old work is missing?**
Work done in the standalone app can be brought over to Claude Science in Claude. The migration FAQs for Claude Science are the place to learn how.

**Anything else.** Questions that these four checks do not settle belong with the Claude Science documentation.